`/v1/messages/count_tokens`, the Claude API token counting endpoint, takes requests that still contain `billing_policy`. That field belongs to Linked billing, the beta Claude Platform OAuth feature for charging usage to a customer's Claude organization. You don't have to remove it before counting. The condition is that the token counting request includes the `user-profiles-billing-2026-10-01` beta header, because the field is accepted when that header is present.